Net change in cash, beginning cash and ending cash are the closing lines of the cash flow statement that Claude builds in Step 5 of a financial modeling workflow. Above them, the financing block records debt issuance, debt repayment, equity issuance, dividends paid and other financing, with repayment and dividends shown in parentheses as `(XX)`. The layout comes from Task 2 of the initiating-coverage skill in the equity-research plugin of Anthropic's financial-services repository.